Before the sprint starts, the lead developer of a veterinary appointment scheduler is listing the access a teammate will need. The teammate's job is to let GitHub Actions runs call the Claude API with short-lived access, and the lead wants nobody stalled waiting for permissions.

That setup is Workload Identity Federation (WIF), in which a workflow exchanges a GitHub identity token for a short-lived Anthropic access token. It has these prerequisites:

- A GitHub repository where the teammate can edit workflow files and grant the `id-token: write` permission.
- Permission in the Claude Console to create service accounts, federation issuers and federation rules for the Anthropic organization.
- The Anthropic organization ID, shown on the Organization page of the Claude Console at `platform.claude.com/settings/organization`.

The teammate should also be familiar with the three WIF concepts involved: service accounts, federation issuers and federation rules.